**Running a command exactly as the agent typed it**

When you run a local worker for a self-hosted Claude Managed Agents server, the aim is a `bash` tool whose shell executes the agent's text unchanged. Shell history calls for two settings. The shell shouldn't treat `!` as pointing at an earlier command, and it shouldn't load or save a history file. An empty `histchars=` handles the first, and `HISTFILE=/dev/null` handles the second. Put both in front of `ant beta:worker poll`, next to `INPUTRC`, which points to a file that disables completion so tab characters survive.